A programming instructor wants a bare-bones Claude Code for a classroom demo. Students should see it run commands and edit files, with none of her project instructions, connected tools or automation shaping the session.

Simple mode, controlled by `CLAUDE_CODE_SIMPLE`, reached that shape over two releases. In Claude Code 2.1.49 it gained the file edit tool in addition to the Bash tool, which allowed direct file editing in simple mode. In version 2.1.50 it also began disabling four things for a fully minimal experience: MCP tools, attachments, hooks and CLAUDE.md file loading.

The version she installs therefore matters. Version 2.1.49 brings file editing alongside Bash. Version 2.1.50 is the release in which simple mode also stops loading her CLAUDE.md file and turns off MCP tools, attachments and hooks.